How often a tool is used, what it costs and how reliable it is can all influence the order in which search results come back to Claude. In a client-side tool search, the developer can include such usage statistics, cost information or reliability scores in the search ranking. The Claude Cookbook recipe "Tool search with embeddings" (November 24, 2025) proposes this as a next step titled "Add tool metadata".